**Exception class: definition and handling**

"Exception class" is the label that a Claude model × effort cost search gives to workloads that are input-heavy, single-shot and effort-flat (largely unaffected by a change in effort). Per-token price dominates cost for them. The staircase walk, which steps down a tier on a pass and up an effort notch on a fail, still starts from its usual cell, the highest cost-plausible new-generation tier at low effort. What changes is the expectation: the walk should descend quickly, so repeat runs are budgeted for the bottom rows.